**Where to confirm a statement about API behavior when contributing to the Ruby SDK**

The official Claude API docs, rather than a bug report or a page written by a third party, are what a contributor should consult before asserting how the API behaves. This covers wording like "the API rejects X" or "model Y requires Z" wherever it appears: in PR text, in an error message or in a doc comment. The rule is written in the CLAUDE.md file of the anthropics/anthropic-sdk-ruby repository.